An idle customer-managed encryption key can break without notice from Claude Platform organization webhooks (beta). Refusals become visible to Anthropic only through requests that use the key, which is why a lack of them can cost you `external_key.failed`. Idleness matters after a failure too. Anthropic waits roughly a day from the last refusal for a success and then stops, so a key left unused through that window might never produce `external_key.recovered`.